"Tickets should go to the right place more often" is a wish that nobody can test. A developer building ticket routing with Claude can turn it into something measurable by sitting down with the support team and attaching a benchmark, a threshold, or a goal to each expectation, for example 90–95 percent of tickets assigned correctly on the first try. The measurable expectations that come out of that joint work are the project's success criteria.